Three `action` values on the `mcp_directory_server_updated` activity in the Claude Compliance API (`GET /v1/compliance/activities`) cover the editing and review of an organization's MCP directory listing. `edited` means that the listing, or the information kept for its review, was saved; most edits to a published listing then wait for review. `submitted` means that a draft listing was sent for review. `pending_edit_discarded` means that an edit not yet published was discarded.